**List Spend Limit Increase Requests (Claude API)**

List Spend Limit Increase Requests is an organization endpoint of the Claude API, called as `GET /v1/organizations/spend_limit_increase_requests`. It returns spend limit increase requests, sorted so that the most recent request comes first. The results leave out any request whose requester is no longer a member. All of its query parameters are optional, so a call to the bare path is valid.

```
GET /v1/organizations/spend_limit_increase_requests
```